Requests tuned for reasoning and reuse on the first-party Claude API keep those settings when sent through an AWS account. A long system prompt, tool definitions or earlier messages can still be cached for 5 minutes, for 1 hour or automatically, since Claude Platform on AWS offers every prompt caching capability. Parameters for effort and adaptive thinking stay the same, and so do those for extended thinking, which is limited to models that support it.